**Where the agent ID goes when listing versions on Bedrock**

*Question:* Listing versions of a Managed Agents agent on Bedrock. Do I pass the agent as a query param, like `?agent=...`?

*Answer:* No, the agent is identified in the URL path. The beta List Agent Versions endpoint on Amazon Bedrock has a single path parameter, `agent_id`, a string holding the ID of the agent whose versions you want. It fills the placeholder in `GET /anthropic/v1/agents/{agent_id}/versions`. For an agent with the ID `agent_011CZkYpogX7uDKUyvBTophP`, the request line is:

```
GET /anthropic/v1/agents/agent_011CZkYpogX7uDKUyvBTophP/versions
```

The query parameters are `limit` and `page`. Both are optional, and both deal with pagination rather than with choosing the agent.